Forty plugins sit in a construction firm's "site-operations" collection in Claude Enterprise, and a script loops over them weekly so that newcomers get the same company-wide access as the rest.

A single Plugins API call replaces the loop. `POST /v1/organizations/plugin_marketplaces/{marketplace_id}` sets the default installation setting of an organization-owned marketplace, which is the API's name for the collection. Any plugin in it that lacks its own organization-wide setting reports that default as its `organization_installation_preference`, and plugins added later do the same. A plugin that holds its own organization-wide setting is not covered by the default.

The body carries one field:

```json
{ "default_installation_preference": "available" }
```

The endpoint works on `manual` marketplaces and on synchronized ones, and it returns the marketplace. It needs an Enterprise Admin API key with `write:plugins`. Pointing it at a member's personal marketplace returns `403`.